Before her team adopts a new way of finding prospects through Claude, a sales operations manager wants to write down exactly which tools come with it, so that her internal guide uses the correct names. The Sprouts Data Intelligence listing in the Claude marketplace, which offers natural language access to Sprouts.ai's B2B prospect database, names seven tools:

- `sprouts_data_intelligence`
- `move_to_sprouts`
- `query_templates`
- `query_refinement`
- `search_history`
- `icp_analysis`
- `sprouts_user_preferences`

The page at https://claude.com/marketplace/plugins/sprouts gives these names without individual descriptions. Her guide can therefore record the seven identifiers as written, along with the overall purpose that the listing states: searching for contacts and companies by job title, industry, location, company size and more.